**Showing incoming chat in a Zoom Video SDK for Web app**

To display who wrote an incoming chat message and what it says, a Zoom Video SDK for Web app needs the author's name and the text. The name comes from `sender.name` and the text from `message`. Alongside those two, the same payload carries `receiver`, `timestamp` and `id`. All of this arrives through the `chat-on-message` event, which is triggered each time a message is received. A minimal listener that prints author and text looks like this:

```javascript
client.on('chat-on-message', (payload) => {
  console.log(`Chat from ${payload.sender.name}: ${payload.message}`);
});
```